**Q: Those `_wo_version` numbers in my MCP OAuth credential config: does Anthropic's API see them, and do they have to match some real version?**

The answer to both is no. In the `auth.mcp_oauth` block of the Anthropic Terraform provider's `anthropic_beta_vault_credential` resource, the companions `access_token_wo_version`, `refresh_token_wo_version` and `client_secret_wo_version` can be any number, and they are never sent to the API themselves. They exist because Terraform never stores write-only values and cannot tell when one changes. Changing a companion sends the matching configured value (`access_token_wo`, `refresh_token_wo` or `client_secret_wo`) to the API in place.